**`deny_reason`: the message attached to a deny**

`deny_reason` is a string or null in the verdict that an AI security server returns for Inference hooks, a Claude Enterprise feature. On a deny, the end user sees it. Text beyond 500 characters is truncated while the deny stays in force. Two cases limit its reach: it is ignored when `action` is `allow`, and on a file frame (a request about an uploaded file) it might not get to the user.

```json
{
  "action": "deny",
  "deny_reason": "Your organization's policy does not allow this prompt."
}
```